Your user approves a tool call, the client sends the approval, and the process then restarts. In a Claude Managed Agents session (beta), that earlier approval can still decide the call, as could one sent from a separate client. The TypeScript reference custom tool loop allows this by treating the first processed `user.tool_confirmation` for a call as the decision. Scripts can exploit the rule to self-approve if they can use an API key, a Claude API access token or a self-hosted worker's cloud credentials, so don't let scripts reach them.